The error code `schema_compilation_rate_limit_exceeded` tells a Claude structured outputs caller that the organization has spent its share of compile time. It arrives on a 429 `rate_limit_error`, before Claude runs, for a request with a JSON output schema. Sending many different schemas is one way to cause it. Once the share is used up, a schema that was compiled earlier can be refused too. The options are to retry later or to send fewer different schemas. On Claude Models on Google Cloud (Google managed) and on Amazon Bedrock, the same case returns a 529 error.